A PHP or Ruby developer who wants running code for falling back after a Claude API refusal will find it in that language's Anthropic SDK repository, and so will a developer using Python, TypeScript, Java, Go or C#. A Rust developer will not, because the Rust SDK repository lacks these programs. In the seven repositories that have them, they sit in the `examples/` folder and are known as the refusal-fallback or `fallbacks` examples.